Late in each session, a support-tools engineer notices that his Claude API agent takes longer to begin answering than it did at the start, even when the new request is a single line. The agent has already read many large files and written notes on them.

What he is seeing fits prefill latency, the time spent processing the input context on a turn. Prefill latency scales with context length: every turn pays to process the full context, regardless of how much of it is still useful. Files that the agent finished with long ago still count toward that cost.

Keeping the context small addresses it. Tool-result clearing suits his file reads, since it drops old, re-fetchable tool results and keeps the record of the call. Compaction, which replaces the conversation with a summary, handles all context growth but costs inference. Both have first-party support in the Claude API.